Noor automates setup for an engineering department that uses Claude Tag. Her C# onboarding program handles most steps, yet a checklist still tells a person to make and name each new team's grouping by hand. She wants to know which package version lets code take over.

The resource in question is the Claude Tag Bundle, and the Anthropic C# SDK gained its operations over several releases. Version 13.21.0 (2026-12-14) added read-only repositories to Claude Tag Bundles. Version 13.25.0 (2026-12-22) added support for creating and renaming Bundles, and for Bundle credentials and domains.

Noor therefore needs 13.25.0 or later to create a Bundle from her program, rename it when a team changes its name, and work with its credentials and domains. A project that needs only read-only repositories has them from 13.21.0.